An inbox-triage tool fetches incoming email for Claude to sort. To save effort, the developer pastes each message body into the `system` prompt. Anyone who can send mail to that inbox can now put text there.

The risk is indirect prompt injection: an attacker who can influence outside content may plant instructions in it that try to redirect Claude. Inbound email is one such channel, along with webpages, user uploads and third-party APIs, and all of it should be handled as untrusted. With the Claude API, keep such material inside `tool_result` blocks, which return a tool's output, and out of `system` prompts and plain user `text` blocks. The fetched email goes back as the answer to the fetch call:

```json
{
  "type": "tool_result",
  "tool_use_id": "toolu_01",
  "content": "Subject: Invoice question ..."
}
```